Two plants report similar efficiency scores, and a corporate quality manager wonders whether they were calculated the same way and over which machines.

Each pulse day record, the daily per-site row in the claude-for-manufacturing plugin, has two required strings that tell her. `quality_convention` states whether quality is "good ÷ (good + scrap)" or first-pass yield, as the report stated it. `oee_basis` states how the site's OEE (overall equipment effectiveness) figure was rolled up, which assets were excluded, and why:

```yaml
quality_convention: "good ÷ (good + scrap); no rework column"
oee_basis: "time-weighted across 5 assets; DOOSAN-PUMA-03 excluded, no output recorded"
```

This example site used good over good plus scrap, weighted five assets by time, and left one machine out because no output was recorded for it. Reading both strings on each plant's record shows her whether the two scores share a method.